Every question sent to a veterinary clinic's after-hours assistant triggers the same lookup of care sheets, and the developer built a dummy tool only to get those sheets in front of Claude. With the Claude Messages API that detour is unnecessary. A `search_result` content block, which wraps a passage with a `source` and a `title` so Claude can cite it, may be returned from a tool call or placed directly in a user message as top-level content:

```json
{
  "role": "user",
  "content": [
    {
      "type": "search_result",
      "source": "kb://care-sheet-12",
      "title": "Post-Surgery Care for Cats",
      "content": [{"type": "text", "text": "Keep the cone on until the stitches are removed."}],
      "citations": {"enabled": true}
    },
    {"type": "text", "text": "When can the cone come off?"}
  ]
}
```

Managed Agents works differently. There, `search_result` blocks are accepted only in tool results, each block needs `citations.enabled` set to `true`, and `agent.message` events don't include citations.